Writing the help text for a football-history chatbot, a developer finds two dates for each Claude model and wonders which one tells fans how far the bot's memory can be trusted.

They measure different things. The reliable knowledge cutoff is the date through which a model's knowledge is most extensive and reliable. The training data cutoff describes the broader range of data used in training. For a statement about dependable recall, the reliable knowledge cutoff is the one to quote.

On the four latest models the two dates match: October 2026 for Claude Opus 5.6 and Claude Sonnet 5.6, and June 2026 for Claude Fable 5.2 and Claude Haiku 5.5. A bot on Claude Sonnet 5.6 would therefore cite October 2026. Anthropic's Transparency Hub, at https://www.anthropic.com/transparency, gives details on both cutoffs.